**The trial nonce in a cost eval**

The trial nonce is a unique value that the Claude Cookbook cost optimization guide (August 9, 2026) generates with Python's `time.time_ns()` at the start of each eval trial. It is prepended to the very beginning of the system prompt sent to the Claude API. This resets the prompt cache for that trial, so agent configurations are compared fairly on cost. `run_eval` is the guide's eval function, which stores the nonce as an attribute.

```python
run_eval.nonce = time.time_ns()
system = f"[trial {getattr(run_eval, 'nonce', 0)}]\n\n" + SYSTEM_PROMPT
```